**`.venv` in the Excel demo agent**

`.venv` is the directory that holds the Python virtual environment of the Excel demo agent, found in `excel-demo/agent` of anthropics/claude-agent-sdk-demos. Two packages are installed in it. `openpyxl` is used for creating and editing Excel files with formulas and formatting. `pandas` is used for data analysis and manipulation. The environment has to be activated before either package is used from it.